**Q: A while back we changed which identity our Claude Managed Agents agent runs as. How do we go back to the default?**

Use the `execution_identity` parameter of the beta Update Agent endpoint, `POST /v1/agents/{agent_id}`. It sets the execution principal for runs of the agent, that is, the identity those runs execute as. Two values restore the default: null, or an object whose type is `service_account`.

```json
{
  "execution_identity": {"type": "service_account"}
}
```

Leaving the field out of the request will not reset it, because omitting `execution_identity` preserves the current setting. The parameter is a full replacement, so any value you send takes the place of the existing one entirely.